A finance analyst at a game studio is budgeting for next quarter. The designers want Claude on their desktops, the studio already buys from a large cloud vendor, and he can't tell whose invoice would show the model usage.

Claude Desktop on third-party (3P) mode fits this case, because it routes model inference through whichever provider the studio configures. The choices are Google Cloud's Agent Platform, Amazon Bedrock, Microsoft Foundry, Claude Platform on AWS, Claude Models on Google Cloud (Anthropic managed), a compatible gateway, or the Anthropic API directly. The configured provider bills the inference usage, and that usage is subject to the studio's agreement with it. If the studio picks Amazon Bedrock, for example, the analyst budgets the usage under that provider. The Claude Desktop application itself stays subject to Anthropic's Commercial Terms of Service.